**I figured every conversation event in the Claude Enterprise audit log has extra details in `event_info`. Do created, renamed and deleted all have fields there?**

Only one of them lists a field. `conversation_renamed`, which records that a conversation was renamed, lists `new_name`, the new name for the conversation. `conversation_created` and `conversation_deleted` list no event info fields, so for those rows you work from `entity_info`, which identifies the `chat_conversation` by its `uuid`. One caution applies to `new_name`: titles and content of chats aren't available for export in audit logs, where only unique identifiers are exported, so don't build on audit exports as a record of chat titles.